**Globs in `disallowed_tools`**

The `disallowed_tools` option of the Claude Agent SDK (`disallowedTools` in TypeScript) supports tool-name globs, which are patterns where `*` stands in for part or all of a tool name. The entry `"*"` matches every tool. The entry `"mcp__*"` matches every MCP tool across all servers. In Python these are written `disallowed_tools=["*"]` and `disallowed_tools=["mcp__*"]`. A TypeScript deny rule covering all MCP tools looks like this:

```typescript
const options = {
  disallowedTools: ["mcp__*"]
};
```